**Which create-request breakpoints persist in a message thread**

Cache breakpoints (`cache_control` markers on blocks) sent with `"thread": {"type": "create"}` stay effective on every later turn when they sit in one of three places: on `tools`, on `system`, or on a message block before the last one. This applies to message threads, a Claude API beta (`message-threads-2026-08-12`). Once sent, a breakpoint is permanent for that thread. A continue request, which carries only new messages, can't resend an earlier message, so it has no way to shift or delete the marker.